# Tunnel CA certificates in the Anthropic Terraform provider

The Anthropic Terraform provider manages an Anthropic organization and its Claude Managed Agents resources as code. It is in public beta, so breaking changes may require updates to a configuration. One of its resources, `anthropic_beta_tunnel_certificate`, represents a CA (certificate authority) certificate attached to a tunnel.

The certificate's role is defined by the gateway that runs in your own network. That gateway has a server certificate, and the server certificate must chain to the CA certificate registered on the tunnel.

A tunnel has room for at most two certificates that are not archived. The second slot exists for handover: with two allowed at once, one certificate can take the place of the other without a gap.

Two String arguments are required, `ca_certificate_pem` and `tunnel_id`, and one argument, `betas`, is optional. The usual pattern takes the tunnel's ID from an `anthropic_beta_tunnel` resource and supplies the certificate text through a variable:

```terraform
variable "tunnel_ca_pem" {
  type        = string
  description = "PEM of the CA certificate that your gateway's server certificate chains to."
}

resource "anthropic_beta_tunnel_certificate" "example_beta_tunnel_certificate" {
  tunnel_id          = anthropic_beta_tunnel.example_beta_tunnel.id
  ca_certificate_pem = var.tunnel_ca_pem

  # When the certificate changes, register the new one before archiving the old one.
  lifecycle {
    create_before_destroy = true
  }
}
```

Access follows the tunnel itself. For certificates, the API accepts the same credentials and the same organizations that it accepts for the `anthropic_beta_tunnel` resource.